**Did the December 2026 URL trimming in the Claude Compliance API Activity Feed rewrite old telemetry destination entries too?**

No, it wasn't retroactive. The change on December 16, 2026 applied to two activity types:

- `platform_telemetry_destination_created`
- `platform_telemetry_destination_updated`

Activities recorded after the change held only the scheme, host, and any port of each destination URL, such as `https://collector.example.com`. Activities recorded before it kept the whole URL. A feed history that spans that date can contain both forms, so one destination may appear with its full URL in an early entry and in shortened form in a later one.